`Ctrl+G` in Claude Code opens your prompt or custom response in your default text editor. `Ctrl+X Ctrl+E` does the same thing and is the readline-native binding. A setting in `/config` named **Show last response in external editor** adds context to the file: when it is on, Claude's previous reply is prepended above your prompt as `#`-commented lines. Claude Code strips that comment block when you save.